**Q: Should I switch all my Claude API agents to programmatic tool calling to make them faster?**

No, it depends on the job. Programmatic tool calling lets the model write one script that makes tool calls from a code execution container. It helps latency most when a job ends in a sum, a filter, or a count, which code does better than the model, and it pays off with many calls or large results. There is a fixed overhead for starting the container and writing the script.

Skip it when a job makes only a few calls with small results, or when the model must read each result before choosing the next call. The November 2026 Claude latency cookbook left it out of its final sweep because its insurance desk agent's tasks took only a few calls with small results.